When the Messages API rejects a request after Claude asked for several tools at once, missing tool results may be the cause. Suppose a response requests a project's status, the site weather and a permit's state, and the application answers only the first. Two calls are left without a result, and the request is refused. This failure comes from a tool-use loop written for one tool call, which looks at the first `tool_use` block, Claude's first tool request, and ignores the rest.